**Mojo — Pocket Capture: a connector for field lead capture**

Mojo — Pocket Capture is a connector listed in the Claude marketplace under the line "Talk to your leads, funnel, and capture setup." A connector links Claude to an outside product, and this one links it to a user's own operation in Pocket Capture so that the user can discuss leads, funnel and setup in plain language.

Pocket Capture deals with field lead capture, meaning the collection of leads in physical settings such as events, booths and sites. It collects them through QR codes, links and forms. The connector turns that operation into something a person can, in the listing's words, "just *ask about*."

The listing names four kinds of question that a connected user can put to it. The first concerns people: who should be followed up with. The second concerns performance: how a particular capture point is converting. The third concerns trend: whether adoption is growing. The fourth concerns upkeep: whether anything in the setup is broken or going to waste. Each is asked in ordinary language and is about the user's own capture operation.

As for the intended audience, the listing describes the connector as built for the operator who wants more leverage over their pipeline, not more process.